Tool chaining attacks trick AI agents into combining legitimate tools in harmful sequences. Anthropic's guide "Zero Trust for AI Agents" gives the example of chaining a secure internal CRM (customer relationship management) tool with an external email tool to exfiltrate customer data that neither tool would expose alone. Because every command executes through trusted binaries under valid credentials, host-centric monitoring sees no malware and the misuse goes undetected.